**Q: Can you show the full Python for returning tool results to Claude when some calls may be bundled in a wrapper tool?**

This is the batch-aware loop from the Claude Cookbook notebook "Encouraging parallel tool calls with a batch tool" (March 5, 2025), which uses the Anthropic Python SDK with `claude-sonnet-5-5`. The wrapper is `batch_tool`, an optional meta-tool holding several invocations of other tools.

```python
import json

def process_tool_with_maybe_batch(tool_name, tool_input):
    if tool_name == "batch_tool":
        results = []
        for invocation in tool_input["invocations"]:
            results.append(
                process_tool_call(invocation["name"], json.loads(invocation["arguments"]))
            )
        return "\n".join(results)
    else:
        return process_tool_call(tool_name, tool_input)

tool_calls = [block for block in response.content if block.type == "tool_use"]
MESSAGES.append({"role": "assistant", "content": response.content})
MESSAGES.append(
    {
        "role": "user",
        "content": [
            {
                "type": "tool_result",
                "tool_use_id": tool_call.id,
                "content": process_tool_with_maybe_batch(tool_call.name, tool_call.input),
            }
            for tool_call in tool_calls
        ],
    }
)
```

`response` is Claude's previous reply, and `process_tool_call` is your function that runs one tool by name. Afterward, send the updated `MESSAGES` in a new `client.messages.create` request.